**Self-check: four questions on the linking stage of linked billing**

These questions cover linked billing in Claude Platform OAuth, which is in beta. A customer approves your app, you exchange a code, and the resulting connection lets you bill their Claude organization through one of your user profiles.

**1. A customer opens the approval page 12 minutes after you created the `request_uri` for the pushed authorization request. What reaches your redirect URI?**
Nothing. The value expired at 10 minutes, so the page shows an error and doesn't return the browser to your app. A second use of the same `request_uri` ends the same way, because each one works once.

**2. That customer reappears in your product. Can you tell them why linking failed?**
You can't. Expiry, reuse and a closed approval page are indistinguishable without a callback. Start a new pushed authorization request and send them to approve.

**3. The code exchange returns `unauthorized_client` with `the client is not registered for this grant`. What is missing?**
The app has no operator service account. Had the default workspace been missing or archived, or had the account not been a member of it, `error_description` would name the workspace problem. A service account that no longer exists has its own procedure; any other cause goes to Anthropic support or your Anthropic account team.

**4. Three seconds after a successful exchange, a correctly formed request gets 403 `user_profile_billing_not_authorized` while the connection status reads `connected`. What now?**
New connections usually work at once but can need about 10 seconds. Wait until about 10 seconds have passed since the exchange, then send the request one more time.